When a change alters what the TypeScript compiler accepts but leaves the running program's behavior intact, Anthropic may release it without a new major version of its TypeScript library for the Claude API. Such a change is backward-incompatible, yet it can arrive in a minor release. This is a stated exception in the versioning policy of `@anthropic-ai/sdk`, the Anthropic TypeScript SDK, which generally keeps to SemVer conventions but allows changes that only affect static types in minor versions.